# Code review: settings meant to rein in Claude Code workflows

A teammate proposes this for their own `~/.claude/settings.json` and plans to have every developer copy it. The goals are smaller dynamic workflows (scripts that orchestrate many subagents) and no ultracode, which an effort cap is supposed to handle.

```json
{
  "workflowSizeGuideline": "small",
  "disableWorkflows": false
}
```

**On `workflowSizeGuideline`.** The key works in any settings file and tells Claude how many agents to aim for. It has a side effect: a value from a file overrides `/config`, and Claude Code hides the Dynamic workflow size row while the file provides it. Developers who want to adjust the size interactively should omit the key and use that row or `/config workflowSizeGuideline=small`. Changes apply from the next prompt.

**On the effort cap.** It won't meet the goal. A cap reduces the effort level of a session with ultracode on but leaves ultracode enabled, and no managed setting rules out ultracode by itself. Where it is available, anyone can run `/effort ultracode`. Turning workflows off does make ultracode unavailable.

**On `disableWorkflows`.** Setting it to `true` in this file turns workflows off for one user and persists across sessions, as does the Dynamic workflows toggle in `/config`. `CLAUDE_CODE_DISABLE_WORKFLOWS=1`, read at startup, is the third personal option.

**On scope.** An organization-wide shutdown belongs in managed settings as `"disableWorkflows": true`, or in the toggle at https://claude.ai/admin-settings/claude-code. Relying only on that toggle or on server-managed settings leaves a gap, because workflows can still run when `ANTHROPIC_BASE_URL` points at an LLM gateway.